**Action review in Manual, Accept edits, and Auto mode**

Manual, Accept edits, and Auto mode are permission modes in which Claude's actions on a site in the built-in browser of Claude Desktop on third-party (3P) are reviewed, where Auto mode is available. After Claude Code's built-in safety check ends, the organization's model provider does the review. An action that doesn't get a review waits for the user's approval or doesn't run. One exception exists: if `builtinBrowserDefaultDomainPolicy` is `block`, some actions in **Manual** and **Accept edits** mode can run without a review on the sites listed in `builtinBrowserAllowedDomains`.